**Q: Is there anything in the Claude marketplace for people who do SEO work in Semrush?**

Yes. Semrush Skills - Automations.app is a plugin listed in the Claude marketplace at claude.com/marketplace/plugins/semrush-skills-automations-app. Its stated purpose is planning Semrush SEO (search engine optimization) workflows, and the listing names eight areas: keyword research, competitor analysis, technical audits, rank tracking, backlinks, content optimization, reporting, and API cost review. The listing has an "Add to Claude" button and a "What's included" list of individual skills, such as `semrush-keyword-research` for Keyword Magic Tool research and `semrush-backlink-gap` for Backlink Gap analysis.